**Q: I thought the audience of a token minted by the Claude Code agent proxy was always whatever we configured on the credential. The Compliance API shows other values. Why?**

The `audience` depends on the credential's configured `target`. On a `ccr_agent_proxy_anthropic_oidc_token_minted` activity from `GET /v1/compliance/activities`, `target` is a value such as "aws", "gcp" or "direct", and `audience` follows it:

- For "aws", it is the fixed token-exchange audience.
- For "gcp", it is the credential row's Google workload identity pool provider URL.
- For "direct", it is the audience configured on the credential row.

Your description fits the "direct" target. The same event also has `token_expires_at`, an optional date-time stating when the minted identity token expires.